A score of 92 from 73.3 points over 80 assessed weight is the worked example in Anthropic's hiring-screener skill (small-business plugin). The points come from 35 + 25 + (20 × 2/3). The sample candidate, Candidate 12, showed no evidence for two criteria, work orders and controls, so both were scored as dashes. Their combined weight of 20 was dropped from both sides of the division, as `rubric.md` specifies. Each scored criterion carries quoted evidence, and the skill describes the resulting number as reproducible.